A recruiter at a software company advertised a designer role with a salary band, and the hiring manager has since agreed to pay the chosen candidate more than the top of it. She wonders whether the mismatch matters. The pay-transparency check in the hiring-review skill, part of Anthropic's employment-legal plugin in the anthropics/claude-for-legal repository, addresses this with two questions. First, does the jurisdiction where the person will work require a salary range in the job posting? Second, if it does, is this offer within the posted range?

The skill stores no answer to the first question. It tells Claude to research the current rule, including any recent amendments or new enforcement guidance, and to cite primary sources. The finding goes under "Jurisdiction-specific requirements" in the review, which is a draft for an attorney to verify.